**Q: Okay, so I have a heading for one of my investment arguments. What actually goes underneath it if I follow the initiating-coverage report template?**

In the Equity Research Initiation Report Template from Anthropic's anthropics/financial-services repository, each titled argument is called a thesis pillar. A pillar begins with an opening sentence containing a key statistic, followed by three paragraphs. The first quantifies the market opportunity: current market size, growth drivers and the company's positioning. The second explains why the company will capture share, covering competitive advantages, go-to-market strategy and early traction or proof points. The third addresses financial impact through revenue opportunity, margin profile and timeline. The template spells this out for Thesis Pillar 1 and tells the writer to use a similar structure for Pillars 2 and 3.